**Claude Fable 5.1 tells users "see the diff above," yet our app never displays command results. Where does the fix go?**

The model needs to learn that the output is invisible; otherwise Claude Fable 5.1 might run commands just to "show" users something your UI hides or collapses. Each time you return tool output that users can't see, follow it with a turn-scoped system message: a `role: "system"` entry in `messages` with `clear_at: "next_user_message"`, which the API clears once a later user message exists. The feature is in beta and needs the `mid-conversation-system-clear-at-2026-08-21` header. Use text like this:

```text
Only you see that command's output — the user's terminal shows at most a few lines of it. If the user needs to read any of it, put it in your reply.
```